**`"inline_agents": {"type": "disabled"}` in a cost-split research team**

`inline_agents` is a key found in both the `subagents` block and the `workflows` block of a `multiagent_20261001` configuration in Claude Managed Agents (beta). A research lead paired with a low-cost worker disables it in both and names the worker in each `predefined_agents` list. Together these settings send reading to the cheaper worker whether the lead spawns subagent threads or starts a workflow run. Python SDK fragment, with `worker` as the `claude-haiku-5-5` agent:

```python
"subagents": {"type": "enabled", "predefined_agents": [worker.id, {"type": "self"}],
              "inline_agents": {"type": "disabled"}},
"workflows": {"type": "enabled", "predefined_agents": [worker.id],
              "inline_agents": {"type": "disabled"}}
```